Combining `itemClass` with `minItems: 1` in one `#[Constrained]` attribute declares a non-empty array of nested models in the Claude PHP SDK. For structured outputs, which tie Claude's response to a JSON schema, `itemClass` names the `StructuredOutputModel` class of each element and `minItems: 1` rules out an empty list.

```php
class Address implements StructuredOutputModel { use StructuredOutputModelTrait; public string $street; }

// inside another model class
#[Constrained(itemClass: Address::class, minItems: 1)]
public array $addresses;
```

Both arguments are sent in the schema and enforced by the API. The value 1 is the highest that `minItems` allows.